**I want the root cause, no code changes. Will Claude Tag always open a PR?**

No, you decide how far it goes. Claude Tag, the @Claude that can work on bugs reported in your engineering channel, supports a diagnosis-only request. Reply in the bug report's thread, name the connected repository, and ask for the cause only. Claude then posts its findings in the thread. It leaves the code unchanged and opens no pull request. A request such as "Find the cause of this bug in the exports repository, but don't fix it" sets that limit. A draft pull request is what you get when you ask Claude to reproduce and fix the bug.